Where should Claude's commands actually run? A developer on the Claude API whose harness will receive each shell command that Claude emits and execute it is describing the bash tool, which is client-side. A developer who wants no client-side execution at all, with the work done in an Anthropic-hosted container, is describing the code execution tool, which is server-side. Anthropic provides both, so the deciding question is which party executes the code.